The Microsoft Dataverse plugin for coding agents has example prompts that reach past working with records into schema, solution and administration tasks. For schema, its listing gives "Create a customer feedback table with name, rating, and comment columns". For solutions, it gives "Pull the schema and pack it into a solution". For administration, the example is "Add a teammate to the sales team on the dev environment".